Suppose a person signs in to your app with Claude, and a later token refresh returns an email address that differs from the one seen at sign-in. Handle that changed address as unverified. Had the refresh returned the identical address, you would go on treating it just as you did when the person signed in. This comparison works only if the app recorded, at every sign-in, both the address and the presence or absence of `email_verified`. Refreshed ID tokens in this Beta Service omit that claim.